**Thinking, the context window and the prompt cache**

Thinking on Claude Platform affects two other parts of the Claude API. It counts against the context window, so the space that it uses has to be included when a developer plans the size of a conversation. It also interacts with the prompt cache, and certain changes can invalidate that cache. An application that combines thinking with caching needs to account for both effects.